Flipping through freshly generated handouts, a homeschooling parent notices that a boxed feature from the original textbook page appears nowhere. He wonders whether Claude overlooked it.

Materials adapted by Claude Opus 5.5 in Claude Cowork don't necessarily carry over every part of a page. Claude Academy's plate tectonics example shows two omissions. Claude left the textbook's "Careers in Geology" box out of all versions because it wasn't part of the standard the teacher named. It also dropped a small inset map from the simplified, redrawn diagram, because the map didn't reproduce clearly enough to include.

Claude reported both omissions in the short note returned with the files, which lists anything from the page that didn't fit. The parent should read that note first to see whether his missing box is listed there.